Two different words turn up in names when you operate a Claude Code self-hosted runner, the process that executes cloud sessions on your own infrastructure (a Team and Enterprise public beta). CLI flags and env var names say `environment`, with `--environment-secret-file` as one example. A small number of the variables handed to hooks haven't followed that naming and still say `pool`, which is why a hook script reads a variable such as `CLAUDE_RUNNER_POOL_ID`.